A privacy program coordinator suspects that the company's day-to-day practice has moved ahead of its published promises, and wants to know what a tool needs in order to check.

In the privacy-legal plugin from Anthropic's claude-for-legal GitHub repository, the "Outputs" section of the practice profile holds those locations and dates:

```markdown
**Outputs folder:** [path where completed PIAs, DPA reviews, and triage results are saved]
**Naming convention:** [file naming pattern, or "ad hoc"]
**Privacy policy document:** [path or URL to the actual published privacy policy]
**Policy last updated:** [date]
**Last policy sweep:** [date of last policy-monitor crawl — updated automatically]
```

PIAs are privacy impact assessments and DPAs are data processing agreements. The policy-monitor skill crawls the outputs folder to detect drift from the written policy; without that path, it runs only in direct-query mode. The last sweep date needs no manual upkeep, since it is updated automatically.